`anthropic-beta`, `Authorization`, and `X-Relay-*` are the headers with rules when a forward proxy intercepts TLS for a Claude Enterprise MCP tunnel. `anthropic-beta` passes unchanged in the setup component's requests to `api.anthropic.com`, under either inspection choice. `Authorization` stays out of the proxy's logs, also under either choice. If the proxy inspects all connections, `Authorization` and `X-Relay-*` additionally pass unchanged for `elm.relay.anthropic.com` and `maple.relay.anthropic.com`.